A data analyst at a drug discovery company has predicted labels for a new blood dataset. Before handing them on, he wants to separate the cells the model was sure about from the doubtful ones and report how many fall in each group.

Confidence filtering does this, as shown in the scvi-tools label transfer guide of Anthropic's bio-research plugin. After scANVI label transfer, each query cell has a `prediction_score`, the highest of its prediction probabilities. The example uses a threshold of 0.7: cells at or above it are high confidence, and cells below it are low confidence. The count and percentage of each group are printed.

```python
confidence_threshold = 0.7

high_conf = adata_query[adata_query.obs['prediction_score'] >= confidence_threshold].copy()
low_conf = adata_query[adata_query.obs['prediction_score'] < confidence_threshold].copy()

print(f"High confidence: {len(high_conf)} ({len(high_conf)/len(adata_query)*100:.1f}%)")
print(f"Low confidence: {len(low_conf)} ({len(low_conf)/len(adata_query)*100:.1f}%)")
```